**`claude-for-msft-365-install`**

`claude-for-msft-365-install` is separate tooling kept in the `anthropics/financial-services` GitHub repository. The README of Anthropic's claude-for-legal repository directs IT admins to it when they deploy the Claude for Microsoft 365 add-in against their own cloud rather than Anthropic's API. The own-cloud options it names are Vertex AI, Bedrock, or an internal gateway. The tooling's address is:

```
https://github.com/anthropics/financial-services/tree/main/claude-for-msft-365-install
```